# Glossary: the vocabulary of a paused Managed Agents session

These terms belong to the session event stream of Claude Managed Agents, a beta feature that uses the header `managed-agents-2026-04-01`.

**Tool call event.** The session announces each tool call with one of three event types: `agent.custom_tool_use`, `agent.tool_use`, or `agent.mcp_tool_use`.

**Blocking call.** A tool call that can hold up the session until you answer it. A session can pause this way when the agent calls a custom tool (one that your own system runs), or when a permission policy requires your confirmation. After you resolve every blocking call, the session carries on.

**`session.status_idle`.** The event that signals the agent has stopped and is waiting for input. Its `stop_reason.type` gives the cause.

**`requires_action`.** The stop reason sent when a call still awaits your answer and the session has nothing else to do. The IDs of the waiting calls are in `stop_reason.event_ids`.

**Async tools.** In a session that has them, the agent can keep working while a call waits. The `requires_action` idle event can then come much later, or not at all, so respond to each call when its own event shows up.

**`end_turn`.** The stop reason for a finished turn. An interrupt that you send produces this same value, so `end_turn` covers both a turn the agent completed and one you cut short.

**`processed_at`.** A timestamp on every event in the session's history, filled in when the event finishes processing. An event you send, such as `user.message`, carries `null` here while it waits in the queue behind earlier events.

**Processed on receipt.** The handling given to three events that never show an empty timestamp: `user.define_outcome`, `user.custom_tool_result`, and `user.tool_result`. The server echoes them back with `processed_at` already set.